A QA tester at an insurance software company is building a mock server so that the test suite runs without network access. One test covers the button that removes a document previously uploaded to the Claude API, and he needs the mock to answer exactly as a successful real call would.

That button calls the Claude API's Delete File endpoint, `DELETE /v1/files/{file_id}`. When the deletion succeeds, the endpoint replies with HTTP status 200 and a JSON body like this one:

```json
{
  "id": "file_011CNha8iCJcU1wXNR6q4V8w",
  "type": "file_deleted"
}
```

The `id` value is the ID of the deleted file, and `type` reads `"file_deleted"`. His mock should return status 200 with this body rather than an empty response, filling in whichever file ID the test requested.